**Is Claude Opus 5.6 covered by client-side fallback on Amazon Bedrock?**

*It's supported on the Claude API, so I assumed Bedrock was identical.*

It isn't. Client-side fallback is the SDK middleware that retries a refused Messages API request on your listed models. On Amazon Bedrock it is in beta for eight models: Claude Fable 5.1, Claude Mythos 5.1, Claude Fable 5, Claude Mythos 5, Claude Opus 5.5, Claude Opus 5, Claude Sonnet 5.5, and Claude Haiku 5.5.

Claude Opus 5.6 is missing from that list, along with Claude Fable 5.2, Claude Mythos 5.2, and Claude Sonnet 5.6. Amazon Bedrock (bedrock-runtime) is a separate platform entry whose list does include those four, so confirm which of the two you use.